A co-investigator would like to add two questionnaires and an extra blood draw to a Phase 3 trial because the data might be interesting someday. The principal investigator needs grounds for deciding.

The NIH/FDA clinical trial protocol template, which the clinical-trial-protocol skill in Anthropic's `anthropics/healthcare` repository carries as an asset, supplies a test. For the Schedule of Activities, the Section 1.3 listing of what is done at each visit, it advises: "Only include procedures that contribute to participant eligibility and study objectives and endpoints." Other procedures are not banned, but they should be done sparingly and with consideration. The stated reason is that they may add unnecessary complexity and detract from recruitment.

So the investigator asks of each proposal whether it serves eligibility, an objective or an endpoint, and weighs anything that serves none of these against the added complexity and the effect on recruitment.